**Connected apps in Claude: how suggestions begin**

A connected app is an outside service, such as Spotify, Instacart or AllTrails, that a person has linked to Claude. Connected apps are available on Claude, Claude Desktop, and Claude for iOS/Android, although installing an app on mobile is currently in beta.

Once an app is connected, the person doesn't have to ask for it by name every time they want its help. Claude can bring up a connected app on its own when the app fits what the person is doing. Claude pays attention to what is being asked in the conversation, and when a connected app matches that context, the suggestion appears in the thread.

Two cases show the pattern. Someone who has connected AllTrails and asks about a weekend hike may see Claude pull up trails nearby, even though the word "AllTrails" never appeared in the message. Someone who has connected Instacart and asks for help putting together a dinner may find that Claude starts building a cart.

The current message is not the only input. Through memory, Claude also draws on context that the person shared in earlier conversations, and it uses that context to make a suggestion more relevant. If the hiker once told Claude that they have a dog, the trail search can filter for dog-friendly options by default, without the dog being mentioned again in the request about the weekend.